**Retiring the laptop that starts the morning job**

An old laptop under the desk of Ben, a recruiter's IT contractor in San Diego, wakes at 7 each morning and starts an agent that sorts new applications. When the laptop loses power, nothing runs.

A Managed Agents deployment can fire on its own. The Claude API's beta `POST /v1/deployments` endpoint takes an optional `schedule` with `type: "cron"`, and when it is present the deployment fires automatically on a recurring basis. Setting `schedule` makes two fields required: `expression` and `timezone`. The `timezone` must be an IANA timezone identifier such as "America/Los_Angeles" or "UTC", and it is validated against the IANA timezone database.

```json
"schedule": {
  "type": "cron",
  "expression": "0 7 * * *",
  "timezone": "America/Los_Angeles"
}
```

The expression is 5-field POSIX cron, and this one means 7:00 every day.